# Code Review: Re-enabling the Claude Code Survey for an Internal Collector

A team already sets `CLAUDE_CODE_DISABLE_NONESSENTIAL_TRAFFIC` on developer machines and runs its own OpenTelemetry collector. This change was proposed for the shared shell profile:

```bash
# Collect session ratings and full transcripts in our collector
export CLAUDE_CODE_ENABLE_FEEDBACK_SURVEY_FOR_OTEL=1
```

**The variable is the right one.** Claude Code's session quality survey ("How is Claude doing this session?") is disabled whenever nonessential traffic is blocked. This flag exists for organizations in exactly that position that capture survey responses in their own collector.

**The comment is wrong.** The flag logs ratings to the configured collector and nowhere else. The follow-up that asks to share a transcript stays disabled, along with every other kind of Anthropic-bound feedback traffic. The rating prompt carries no transcripts, inputs, outputs, or other session data, and even "Dismiss" records only a rating. Suggested text:

```bash
# Log survey ratings to our OpenTelemetry collector only
export CLAUDE_CODE_ENABLE_FEEDBACK_SURVEY_FOR_OTEL=1
```

**Where transcripts do live.** Claude Code keeps them in plaintext on each machine under `~/.claude/projects/` to support resuming sessions. The default lifetime is 30 days, adjustable through `cleanupPeriodDays`. Sessions started or most recently continued in Claude Desktop or Cowork are exempt from that limit by default.

**If developers find the prompt too frequent.** Put `feedbackSurveyRate` in the settings file with a probability from `0` to `1`. For reference, `CLAUDE_CODE_DISABLE_FEEDBACK_SURVEY=1` is the dedicated off switch, and `DISABLE_TELEMETRY` or `DO_NOT_TRACK` being set also disables the survey.